When teams need to work together inside a mobile app that has its own branding, a Zoom Video SDK Flutter app can have them join sessions by name in a branded interface. Chat, share helpers and the command channel supply the means of collaboration. The Flutter guide in the Video SDK skill of the Zoom plugin for Claude, found in `anthropics/knowledge-work-plugins`, calls this design the custom mobile collaboration room.